**Q: I've got an agent drafting emails and I want to tell it when it got something wrong. What kind of feedback works best?**

Clearly defined rules work best, in Anthropic's view. Its article "Building agents with the Claude Agent SDK" (September 29, 2025) says the best form of feedback is to provide clearly defined rules for an output and then explain which rules failed and why.

The article's example happens to be an email agent, with two checks of different severity. The first asks whether the email address is valid, and an invalid address throws an error. The second asks whether the user has sent an email to that address before, and the outcome of that check is a warning.